**Who decides whether a request gets through, Google or Anthropic?**

*I'm drawing a diagram of our traffic to Claude Models on Google Cloud (Anthropic managed). Where do the access checks happen?*

Access belongs to Google Cloud. Each request first reaches its gateway at `claude.googleapis.com`, which works through three steps in order:

1. It checks your Google Cloud credentials.
2. It checks that the caller holds the IAM permission (Google Cloud's access permission) that this request needs. A caller without that permission gets an HTTP 403 error from Google Cloud.
3. It forwards the request to Anthropic, and Anthropic validates it.

In your diagram, put the credential and permission checks at the Google gateway, ahead of Anthropic's validation. Permissions are granted through IAM roles.